**Getting an agent to run tools, not just read advice**

Priya, a backend developer, has written instructions that tell an AI agent how her team tidies a repository. She wants the agent to run the linter and her own cleanup logic itself, rather than only describe those steps.

An Agent Skill handles both jobs, because its `SKILL.md` instructions file can tell the agent to run shell commands. There are two routes. For work that a published package already does, she writes a one-off command straight into `SKILL.md`:

```bash
uvx ruff@0.8.0 check .
```

For her own reusable logic, she bundles an executable script in the skill's `scripts/` directory and has the agent call it:

```bash
python3 scripts/process.py --input results.json
```

The first route needs no bundled code. The second keeps her custom logic inside the skill, ready for reuse.